Before forwarding chats to Claude, an escape-room hint service runs its own checker. The checker insists that players and assistant strictly take turns and that instructions never appear partway through. It rejects many real chats, and nobody remembers where its rules came from.

The Claude Messages API sets three rules for the roles in the `messages` list. First, the opening message must have the role `user`. Second, consecutive messages with the same role are allowed, and the API combines them into a single turn. Third, `role: "system"` messages may appear mid-conversation on models that support them, with no beta header needed.

The checker should keep a test for the first rule and drop its demand for strict alternation. It should accept a mid-conversation system message only when the chosen model supports one.